Switching a Go request from one Claude model to another comes down to editing the text between two quotation marks. A model is chosen in the Claude API Go SDK by writing its id as a plain string literal in the request parameters:

```go
Model: "claude-sonnet-5-6",
```

Nothing has to be cast or looked up first. The reason lies in the SDK's model type, `anthropic.Model`, which is an alias for `string` and therefore accepts any quoted id directly.